**Q: What exactly goes in the request for a Zoom S2S token, and what comes back?**

For Server-to-Server (S2S) OAuth, the Zoom plugin's OAuth guide (from the partner-built Claude plugin in anthropics/knowledge-work-plugins) has the backend POST to `https://zoom.us/oauth/token` with this form body:

```
grant_type=account_credentials
account_id={ACCOUNT_ID}
```

Two headers accompany it. `Content-Type` is `application/x-www-form-urlencoded`, and `Authorization` is `Basic` followed by the base64 encoding of `CLIENT_ID:CLIENT_SECRET`. Zoom validates the credentials and returns `access_token`, `expires_in`, `scope` and `token_type`. The backend then sends that access token as a Bearer token on its API requests, where it is valid for 1 hour.